**Q: What Claude Code knowledge is assumed for Anthropic's Level 2 workshop?**

Claude Code, Level 2 expects you to be comfortable with what Level 1 covers. That list has six items: CLAUDE.md, plan mode, skills, subagents, hooks and /code-review. You can have learned them in either of two ways, by taking Claude Code, Level 1 or through your own use of Claude Code. One of them, subagents, appears directly in the Level 2 agenda, where participants use subagents to run the pieces of a project in parallel.